After an acquisition, a head of legal at a medical supplies distributor is about to switch on automatic weekly checks of rule changes. The settings for what counts as important were written two years earlier, for a smaller business.

She should revisit them first. In Reg Monitor, the template in Anthropic's claude-for-legal repository, the `materiality-filter` worker reads the `## Materiality threshold` section of the regulatory-legal configuration. That section has three tiers: always material, review-worthy and FYI.

The threshold is the team's own calibration, not law. If it is stale or was tuned for a different risk posture, the triage is stale too. Set too low, it floods the digest; set too high, it misses obligations with deadlines. The README's advice is to confirm that the tiers reflect the current risk posture before enabling scheduled runs.